Priya manages operations at a furniture wholesaler whose orders pass through a web shop, an accounting package and a shipping service. She already works with Claude each day and wonders whether she could set up and look after the links between those systems from the same place.

The Claude marketplace on claude.com lists a Celigo connector for this purpose. Its stated job is to "Build and manage automations across hundreds of apps." The connector comes from Celigo, whose platform integrator.io runs the automations, and Celigo says they can be built and managed with natural language commands. To use it, Priya opens the Celigo listing in the Claude marketplace and selects "Add to Claude", which opens in a new tab.